A bootstrap endpoint for the Claude Office add-in can use `{{gateway_token}}` in an MCP server's `url` or `headers` without repeating `gateway_token` in its own JSON, provided the key is already set in the manifest or an extension attr. This works because templates are resolved against all three layers together, with extension attrs overriding manifest params and the bootstrap response overriding both. The claude-for-msft-365-install plugin's guide calls this layering the merged config chain.